**Which slash command creates a competitive landscape analysis?**

For a competitive landscape analysis of a company or an industry, Claude for Financial Services (Anthropic's GitHub repository anthropics/financial-services) provides a dedicated slash command. It takes the company or industry as its argument, which the hint `[company or industry]` signals, and it carries the description "Create a competitive landscape analysis". The command is named `competitive-analysis`, and it ships in the financial-analysis vertical plugin, one of the repository's bundles of skills, slash commands and data connectors.